**Q: I found an `infrastructure` folder in anthropics/riv2025-long-horizon-coding-agent-demo. Can I just deploy it as my production setup?**

Not as it stands. The folder holds AWS CDK (Cloud Development Kit) code for deploying the demo's Claude Code Agent, but the repository was built for the AWS re:Invent 2025 demo and has since been archived. It is no longer maintained, so it will receive no updates, bug fixes or security patches, and issues and pull requests will not be reviewed. The code is provided as-is for reference. The repository's README says to treat it as a starting point rather than a production-ready template, and to review the IAM policies, the agent's command allowlist and the test-verification gates against your own threat model before deploying to any account that holds real workloads or data.